**One JSON payload, three destinations**

A payload such as `{"description": "updated", "system": "...", "version": 1}` sets a new description and system prompt on an agent, provided the agent is still at version 1. It can be sent unchanged to `api.anthropic.com`, to Claude Platform on AWS, or to Google Cloud (Anthropic managed). Switching platforms means changing only the address, the credentials and the place where the workspace is given. The beta Managed Agents endpoint that accepts this body is Update Agent.